**Connecting SAML, OIDC and SCIM to a new Claude identity provider**

Once a parent organization has added and named an identity provider, its SAML or OIDC application still has to be connected, and so does SCIM if users and groups are to be synced from a directory. Both connections are made in the setup portal. The admin opens the identity provider and selects "Configure SSO" for the application, then "Set up directory sync" for SCIM. An organization that doesn't use directory sync skips the second step. Claude's multiple identity providers beta covers parent organizations in centralized management on Enterprise plans and Claude Platform.